**How do I make Claude Code remember a new rule after the initial setup?**

*I already ran `/init` a while ago, and now I want it to follow a naming convention.*

Add the rule to CLAUDE.md, the file that Claude Code automatically includes as context in future conversations. There are two ways to do it. The first is to ask Claude to write the note for you:

```
Add "Always use descriptive variable names" to CLAUDE.md
```

The second is to make the edit yourself. Run the `/memory` command, which opens your CLAUDE.md files for editing:

```
/memory
```

Asking Claude suits a quick one-line rule like yours, while `/memory` lets you see the file and change the wording directly.